For an onboarding portal at an insurance broker, a developer wants to display which teams have their own access rule on a company plugin. The Plugins API, available to Claude Enterprise organizations, offers `GET /v1/organizations/plugins/{plugin_id}/installation_settings` with scope `read:plugins`. It lists the settings an organization-owned plugin holds, ordered by `created_at` descending: its organization-wide setting and each group's setting. The `target_type` filter takes `organization` or `rbac_group`, and the second suits a teams-only view. In Python:

```python
client = anthropic.Anthropic()

settings = client.organization.plugins.installation_settings.list(
    "plugin_01Hq3vX8kZcN2mB7pR4tY9wL"
)

for setting in settings:
    print(f"{setting.plugin_id}: {setting.installation_preference}")
```

The SDK fetches further pages automatically. If no organization-wide entry shows up, the plugin is inheriting its marketplace's default, and the portal should present it that way.